# Computer use as a form of tool use

Computer use is the capability that lets Claude operate a computer interface, and it works exactly like regular tool use. Both rest on the same foundation. What changes is the thing on the other end of the request: an ordinary tool might call a weather API or a database function, while the computer tool asks for interactions with a computer interface.

Any tool use begins with a request that has two parts. One is the user message. The other is a tool schema, a description of the extra functionality that the developer is exposing to Claude. From there the exchange runs in five steps:

1. The developer sends Claude a question together with the schemas of the available tools.
2. Claude analyzes the request and decides that it needs a tool.
3. Claude answers with a tool use request, which contains the tool's name and the required inputs.
4. The developer's server executes the tool function and returns the result.
5. The developer sends that tool result back to Claude.

Step four is where computer use asks something new of the developer. A weather function only has to fetch data, but a computer tool has to produce simulated input, such as a mouse click or a keystroke. Computer use therefore needs a computing environment that can programmatically execute the actions Claude requests. The other four steps keep their familiar shape, so a developer who has already built a tool use exchange, for example with Claude on Amazon Bedrock, knows the message pattern that computer use follows.